Before her paralegals connect a patent search service to their assistant, a legal operations manager asks a practical question: could it alter or delete the patent lists the team has built up?

For the Patlytics connector in the Claude marketplace, the listing's answer is that its five tools are all read-only, meaning they retrieve information rather than change it. The tools are:

- `find_similar_patents`
- `get_patent`
- `list_portfolios`
- `list_vault_patents`
- `search_npl`

Together they cover semantic patent search, patent lookup, non-patent literature search, and listings of the organization's Workspace patents and the user's Patent Vault. None of the five writes anything. Work that produces new material, such as patent drafting or claim charts, runs in the Patlytics web app instead.